Someone mentions Claude in a Slack channel and gets back only a message saying the legacy bot is retired. That reply means the channel still runs Legacy, the earlier Claude in Slack, either through its own setting or through one passed down from above. An admin fixes this in the Claude Tag admin console by choosing `New` for `Claude Tag version`. The change can go on the channel, on the channel's workspace, or on the Slack page (`Default Slack access` on the earlier admin page), whichever one the Legacy value comes from.